**A successful call in which thinking was silently off**

Some prefill conflicts in the Messages API raise a 400 error, but one produces no error at all. On Claude 4.5 and earlier models, a request can ask for extended thinking, end `messages` with an `assistant` message that the developer wrote (a prefill), and still succeed. What goes missing is the `thinking` block, because the API regards thinking as off for that request. Code that looks for the block won't find one. The setting being overridden is `thinking.type` set to `enabled`.